Reflect is the entry in Claude's Settings that opens the monthly recap, a summary of how you have been using Claude. It is available on Free, Pro, Max and Ultra plans and is not available on Team or Enterprise plans, so the plan is one thing to check when Reflect is missing. The recap also isn't on every account yet, which means accounts on the same plan may not all see it.